MIT is the license covering the terminal tool that drives QuickDesign's image, video, ad-creation and brand features. Anyone checking licensing terms before installing it from npm will find MIT named in the project's README. The tool in question is the npm package @quickdesign/cli, which provides the `quickdesign` command.